**The two documents of the tax-season-organizer skill, compared**

Anthropic's Small Business plugin, kept in the anthropics/knowledge-work-plugins GitHub repository, includes a skill called tax-season-organizer. The skill defines an output format for each of two paths. Path 1 is a quarterly estimated tax summary, and Path 2 is a 1099 prep package covering payments to contractors. In both documents the not-tax-advice line appears in the header itself, not just in chat.

| | Path 1: quarterly estimated tax summary | Path 2: 1099 prep package |
|---|---|---|
| Number of sections | Eight | Seven |
| H2 heading | "Estimated tax summary", the quarter and the tax year | "1099 prep list" and the tax year |
| Subline | Prepared date, the year the rate tables came from, "For review by your accountant." | Prepared date, "For review by your accountant," and "Not tax advice." |

Each path fixes the order of its sections. Path 1 runs from the header to the YTD (year-to-date) snapshot, then self-employment tax, the federal income tax estimate, total estimated annual liability, the quarterly payment, the safe harbor note and, last, the assumptions.

Path 2 starts with its header and a summary. After those come the 1099-NEC candidates table, the missing W-9 action list, the near-threshold table, the payment processor note and the next steps checklist.

The two headers differ in a few details. Only the estimated tax summary names a quarter and states which year its rate tables came from. Both give the tax year and the prepared date, and both direct the document to the owner's accountant for review.